The sandbox in Claude Code saw several changes in version 2.1.353. A site's "always allow" ends as soon as its rule is deleted in `/permissions`, with no restart, in foreground sessions. `/background` asks first when a running sandboxed command would lose its network access. Claude Code asks for approval when a gateway's managed settings turn on `sandbox.autoAllowBashIfSandboxed`. A new shortcut, `ctrl+x d`, denies a blocked site or command and goes on to the next prompt.